**After an offboarding, the departed member's key in our production workspace kept going, but her Claude Code key died. Both looked like workspace keys to me, so why the difference?**

The Claude Code workspace is the exception to the general rule. Workspace API keys normally continue to work after a user is removed from the organization, which explains why the production key is still live. In the Claude Code workspace, however, each key is bound to the member who created it, and it stops working when that member is removed. If you don't want the production key to stay usable, handle it separately: the Admin API can read, rename, and change the status of existing keys. Any replacement key has to be created in the Claude Console.